Access that was revoked, never set up, or set up by a method the Verification Portal for Claude Platform has stopped accepting can make the refresh of an already linked cloud account fail. The failure doesn't undo the link in the meantime. Granting the access a second time is the remedy, and the message that signals the need for it after a refresh is “Couldn’t verify access”.